**`disableRemotePreviewScripts` and `disableBrowserExternalNavigation`**

`disableRemotePreviewScripts` and `disableBrowserExternalNavigation` are keys in Claude Code's managed settings. Claude Desktop v7.37095.0 (2026-11-24) extended both to cover the Files pane. Where either key is `true`, the Files pane shows `.html` files from SSH and WSL as code. A new settings file needs `"parentSettingsBehavior": "merge"` to keep Desktop's policy.

```json
{
  "parentSettingsBehavior": "merge",
  "disableRemotePreviewScripts": true
}
```